# Read and Write Scopes Compared: Zoom Tickets, VOD Channels and IQ Comments

Among Zoom's classic OAuth scopes, the permissions that an app requests for particular APIs, a write scope's API list sometimes repeats the read APIs and sometimes does not. Three families from the scope reference in the partner-built Zoom plugin (anthropics/knowledge-work-plugins) show the difference. In each family the `:admin` variant lists the same APIs as its plain counterpart.

| Family | Under `:read` and `:read:admin` | Under `:write` and `:write:admin` |
|---|---|---|
| `zoom_events_tickets` | Get a ticket; List tickets | Create tickets; Update ticket; Delete a ticket |
| `zoom_events_vod_channels` | List channels; Get VOD channel details; List VOD channel videos | Create VOD channel; Update VOD channel; Delete VOD Channel; Add VOD channel videos; Delete VOD channel video; VOD channel actions |
| `iq_comment` | Get conversation comments | Get conversation comments; Add new comments to the conversation; Edit conversation comment; Delete conversation's comment |

For Zoom Events tickets the two columns share nothing. `zoom_events_tickets:write:admin` is described as "View and manage event tickets information", but the get and list APIs are found only under the read scopes.

VOD channels, the on-demand video channels of Zoom Events, follow the same split. The write scopes are described as "View and manage on-demand video channels", and none of their six APIs is among the three listed for the read scopes, which are described as "View on-demand video channels".

Zoom IQ comments differ. Get conversation comments appears on both sides, so the `iq_comment` write scopes list retrieval along with adding, editing and deleting. Every comment API in that row is also listed in a version marked [Deprecated].